**Q: Nutrient DWS is a remote server that Claude Desktop connects to, correct?**

No. Nutrient DWS is a local extension for Claude Desktop, built for document processing with Nutrient, and it runs as a stdio MCP server. In other words, the MCP server that supplies its tools is local and communicates over stdio (standard input and output). The mix-up is understandable, because some requests do use the Nutrient API, and the first such request opens a browser for OAuth. The extension itself, though, is local: it takes files from a sandbox directory that you select and saves its results to local output paths.